When an agent page embeds the Zoom agent portal for a Zoom Cobrowse SDK session, the embedding iframe can be granted autoplay, camera, microphone, display-capture and geolocation. The example in the zoom-cobrowse-sdk skill (Zoom plugin, partner-built, in anthropics/knowledge-work-plugins on GitHub) grants all five in one semicolon-separated value, set on the iframe's `allow` attribute.

```html
allow="autoplay *; camera *; microphone *; display-capture *; geolocation *;"
```